**Q: With structured outputs I've always assumed that once Claude returns my JSON, the job is done. Does that hold when I add async tools?**

That assumption no longer holds. Structured outputs work with async tools in the Claude Messages API, but Claude can end its turn while a call is still running. The JSON response you receive isn't always the final answer.

You have two ways to tell the difference. One is to add a field to your schema that says whether the work has finished, and read it on each response. The other is to check your own running calls before treating the response as final. For example, if your application launched a report job that is still in progress, don't hand the JSON on as the finished result yet.